The session budget of a Claude Managed Agents (beta) session is a single cap, shared by every thread in that session. Its amount is given in cents, so "500" means $5. Each thread's cost is priced at the model served for that thread. As the cap is reached, the threads pause independently of one another.